# How to request a refresh token from an MCP client with `offline_access`

These steps follow SEP-2207 of the Model Context Protocol (MCP), created 2026-02-04. The SEP is Final and preserved as a historical record, so confirm requirements against the current MCP specification. The steps apply to clients that intend to use refresh tokens and can store them securely.

The `offline_access` scope originated in OpenID Connect (OIDC) and lets a client ask explicitly for a refresh token. SEP-2207 permits it as an alternative signal because some Authorization Servers issue refresh tokens only when the scope is explicitly requested. Some of those servers are fully OIDC-compliant, and others simply adopted the convention.

1. Include `refresh_token` in the client's `grant_types` metadata (a SHOULD).
2. Read the Authorization Server Metadata and look in `scopes_supported`. A server that supports the convention lists the scope there, as in this fragment:

   ```json
   { "scopes_supported": ["offline_access"] }
   ```
3. If the scope is listed and the client wants a refresh token, the client MAY add `offline_access` to the scopes from the resource server before making the authorization request.
4. Check for side effects. The SEP lists scope injection as a security consideration: the added scope should not interfere with other scope-related logic or create unexpected authorization prompts.
5. Handle a response with no refresh token. Clients MUST NOT assume that one is guaranteed.

SEP-2207 stated that the official MCP SDKs would provide reference implementations: client-side `offline_access` scope handling in the TypeScript SDK and the Python SDK, an Authorization Server example showing client capability checking, and a client conformance test for validating SDK implementations.